A group's spend total on a Claude apps gateway (Claude Code v2.1.327 or later on replicas and developer machines) can cover Claude Desktop's Code tab, although Chat, Cowork, and other Code tab sessions may still go uncounted. Start by satisfying the conditions under which `code` settings apply in the Code tab. For the gateway to start afterward, every `cli` block has to be renamed to `code` within the same edit. That edit places a setting, for example `attributionProject`, under a gateway policy's `code` key.